Debugging a production issue runs from an error report to a documented pull request in a scenario Anthropic lays out. Along the way, the report is analyzed, log files are searched, the problem is followed across services until its root cause is found, a fix is written that leaves dependent systems working, and tests are created for the edge case. A wrong first hypothesis leads to other explanations instead of a halt. Anthropic's article on the benefits of agentic coding attributes this sequence to an agentic system like Claude Code.